**Design note: what gates a merge when Code Review is on**

A team that adopts Code Review, the managed service in which Claude reviews GitHub pull requests, should know which pieces can stop a merge and which cannot.

*The review.* Taken alone, a review gives no approval and blocks nothing. Authors can merge while findings remain open, provided the repository's own rules don't block the merge.

*The check run.* Marking **Claude Code Review** as a required check does not turn findings into a gate. The check run concludes as neutral, or as skipped after some pushes where an earlier review's result is kept. For a required check, GitHub treats both conclusions as passing.

*Branch protection.* GitHub's setting to require conversation resolution before merging does affect findings. With it on, each finding's thread has to be resolved before the pull request can merge.

*Claude Approvals.* A repository can hold a Claude Approvals policy file. That policy can take a review's result and use it to determine who must approve the pull request. The same policy can also alter which pull requests receive an automatic review.

*Review settings.* The timing of reviews and their thoroughness are set for each repository by an Owner or a Claude Ship admin. Those are the people to ask when a repository's reviews should run at different times or be more or less thorough.

| Piece | Effect on merging |
| - | - |
| Review by itself | None |
| Required check run | Neutral and skipped both pass |
| Required conversation resolution | Every finding's thread must be resolved |
| Claude Approvals policy | Can decide who has to approve |